**Worked example: three moments in a data export that reports progress**

A Python agent calls `claude-opus-5-6` through the Claude Messages API and has a slow custom tool, `export_data`, that writes a line of output per table. The agent uses async tools, so the application answers the call immediately and sends the outcome later. It was built from the sample Python async tool loop, which has no progress updates, meaning results that report new output from a call that hasn't ended. The developer adds them.

*The export starts.* The application answers the call with a `tool_result` whose `status` is `"running"`. This is the call's first running result.

*Two tables are done.* The original `take_finished`, the function that waits for and collects results, would have ignored this moment because it handles only finished calls. The extended version also collects the two new lines and passes them on as an update. They reach `add_results`, the function that writes results into `messages`, which now follows the rules for a response that is left out of `messages`. Those rules require knowing whether a result is a first running result or an update. Both have `status` set to `"running"`, so the developer keeps a separate record of which results are updates.

*An update is skipped.* Later, `add_results` skips an update that holds one more line. Two things follow. The application holds on to that line so the output isn't lost, and it sends no request. The developer placed the skip decision after `add_response`, the step that stores Claude's response.